An auto claim involving an unauthorized driver, who turned out to be the policyholder's son living at home, was wrongly denied in both saved trials of a Claude API agent from the Claude Cookbook's cost optimization guide (August 9, 2026). Fact-gathering was not at fault: the Haiku subagents surfaced that detail. The underwriting manual has an exception that would have led to approval, but the Sonnet decider never saw the manual. It worked from a shortened list of rules that kept the exclusion and dropped its exception, and that list, the rule card, was the origin of the error.